**Rejecting a file write for lack of scope in MCP**

Consider a Model Context Protocol (MCP) client whose access token does not include file write permission, calling an operation that needs it. Following MCP authorization version 2026-07-28 over an HTTP-based transport, a server at `mcp.example.com` would tell the client which scope is required (`files:write`) and where its Protected Resource Metadata document lives. The result is a 403 insufficient-scope response:

```http
HTTP/1.1 403 Forbidden
WWW-Authenticate: Bearer error="insufficient_scope", scope="files:write", resource_metadata="https://mcp.example.com/.well-known/oauth-protected-resource", error_description="File write permission required for this operation"
```